**`mcp-client` headers are alternatives**

An `mcp-client` beta header selects one version of the MCP connector, the Messages API feature that connects to remote Model Context Protocol (MCP) servers. Since `mcp-client-2025-11-20`, `mcp-client-2026-09-15` and `mcp-client-2026-11-21` each enable a different version, they are choices rather than add-ons: a request sends only one, picked from the headers its platform accepts. The API enforces this for the newest header. Pairing `mcp-client-2026-11-21` with any other `mcp-client` header returns a 400 error.